**Q: I'm new to this. I'd like people to log in to my product with their Claude account. What does the whole process look like from start to finish?**

The feature is called signing in with Claude, currently in beta, and the setup has six steps. The first three produce an OAuth app in the Claude Console:

1. Choose a client type, either confidential or public.
2. Create the app.
3. Set up client authentication, which is how your back end proves it is your app. Public clients skip this.
4. Write the sign-in code that uses the OAuth app.
5. Test it.
6. Publish it.

The Console work comes first because your code depends on the app that it creates.